**An Anthropic endpoint outside the Claude Platform API**

Developers who build on the Claude Platform API may expect that starting a Claude Code cloud scheduled task over HTTP belongs to the same API surface. It does not. That capability is limited to claude.ai users, who add an API trigger to a task on the web at claude.ai/code/routines and receive a URL and token for it. The URL they call is the task's `/fire` endpoint, part of the research preview feature that used to be called routines.